**Passing a skill to `/loop` in Claude Code**

`/loop`, the Claude Code command that repeats a prompt during a session, also accepts a skill in place of ordinary prompt text. The skill is then re-run on each iteration:

```text
/loop 20m /review-pr 1234
```

Here the interval is `20m` and the prompt is the `/review-pr` skill with `1234` after it. One restriction applies: when the schedule fires, it only runs skills that Claude is allowed to invoke on its own.